**A reference that survives a path change**

When a memory in a memory store gets a new path, its ID stays the same. Retrieving, updating and deleting a memory all work by passing that ID, a value of the form `mem_...`. In the Anthropic Terraform provider, the ID appears in two places on the `anthropic_beta_memory` data source: as an optional input called `memory_id` and as a read-only attribute called `id`.

```hcl
memory_id = "mem_..."
```